The Cyber Verification Program has platform-specific needs that an Amazon Bedrock customer should look up before using it. An organization that runs Enterprise Frontier Safeguards (EFS) on Bedrock and wants the program should check what the program needs on Bedrock specifically. EFS itself is in beta on that platform, and it is accessed and set up through AWS, not in the Claude Console.